**Q: A job in anthropics/claude-code calls Claude and has an odd runner label ending in "firewall". Fine to swap it for a different runner?**

No. The repository's `CLAUDE.md` says not to move a job that calls Claude to another runner. Those GitHub Actions jobs are set up with this line:

```yaml
runs-on: ubuntu-24.04-firewall
```

That label selects a GitHub-hosted runner that filters the job's outbound network traffic. `CLAUDE.md` calls it the egress-firewall runner and lists it first among the three protections for workflow jobs that call Claude, ahead of the network allow list and auto permission mode. It is meant to stay in place when you edit such a workflow, and a newly added job that calls Claude should use it too.